If the HTTP callback that issues your assertions fails, or the OAuth token endpoint does, a self-hosted Claude Managed Agents server using `oauth_exchange` for short-lived gateway tokens stops the current turn. The session itself can still be used afterward. The cause is recorded in the server log, on the line holding the text `credential supplier failed`. In the session, the failure appears as a `session.error` event whose type is `model_request_failed_error`.